Source documents are defined in the clinical-trial-protocol skill (Anthropic's `anthropics/life-sciences` repository) as original records of clinical findings, observations or activities. Examples include medical records, progress notes, lab reports, imaging reports, ECG printouts and device interrogation reports. They must be contemporaneous, original, accurate and complete, legible, attributable and traceable to the participant by subject ID. Attributable means signed and dated by the person performing or recording the procedure.